Deactivating a Primary Owner in Claude for Government takes preparation: name another Primary Owner if this person is the only one, change the person's role on the Users page, and then have the directory send or resend the deactivation. Without the role change, the deactivation doesn't go through, and demotion of a Primary Owner from the directory is blocked too. The tenant's only active tenant administrator can't be deactivated this way either, and accounts not yet linked to the directory may be refused. These limits are built into directory provisioning.